**How to run a task on Claude Managed Agents with the Python SDK**

Claude Managed Agents (beta) runs an agent on managed infrastructure in place of your own loop. Running a task takes three steps. The code assumes that `client`, an `environment` object and a `task` string already exist.

1. Create the agent. This definition carries the name, model and tools, and it is also where the system prompt belongs; model and system prompt are the same fields as in the Messages API. The tool type `agent_toolset_20260401` supplies the built-in tools.
2. Create a session that points to the agent by ID and version, and to an environment by ID.
3. Open the event stream, send the task inside it as a `user.message` event, and read events until `session.status_idle` arrives.

```python
agent = client.beta.agents.create(
    name="Task Runner",
    model="claude-opus-5-6",
    tools=[{"type": "agent_toolset_20260401"}],
)

session = client.beta.sessions.create(
    agent={"type": "agent", "id": agent.id, "version": agent.version},
    environment_id=environment.id,
)

with client.beta.sessions.events.stream(session.id) as stream:
    client.beta.sessions.events.send(
        session.id,
        events=[{"type": "user.message", "content": [{"type": "text", "text": task}]}],
    )
    for event in stream:
        if event.type == "session.status_idle":
            break
```

The `session.status_idle` event means that the agent has run out of work, so the program needs no completion logic of its own. No `messages` list appears either, since the session holds the history server-side. To give the agent background beyond the task text, use the system prompt, file resources or skills.